`checkJacksonVersionCompatibility` is the Anthropic Java SDK's way to disable its runtime check on Jackson, the library it uses for JSON. It is found on both `AnthropicOkHttpClient` and `AnthropicOkHttpClientAsync`. The intended case is narrow: the SDK has thrown an exception for an incompatible Jackson version, yet the developer is certain that the version is compatible. Once the check is disabled, there is no guarantee that the SDK works correctly.